Pushing an ordinary tool definition onto `tools` ten turns into a Claude API conversation causes a prefix break, since replayed `thinking` blocks need their prior context unchanged. A two-step form avoids that. First, append the new definition as a deferred tool, which is safe while nothing references it. Second, tell the model about it through a system message appended to `messages`. The setting for the first step is `defer_loading: true`, and the block inside that system message is `tool_addition`.